**Finding which phase a Managed Agents workflow run has entered**

To show progress for a workflow run (agent-started background work in the beta Claude Managed Agents API), keep the `phases` array from the run's `workflow_run.created` event. Each time the plan moves into a phase, an event arrives with a `workflow_run_phase_id`, and looking that value up among the stored phase `id` values tells you which phase it is. The event that marks this entry is `workflow_run.phase_started`.